Logging why a Claude API request was refused requires no parsing of the reply text in Ruby. A refused message arrives with a category and an explanation in structured form. Code using the Anthropic Ruby SDK first compares `message.stop_reason` with the Symbol `:refusal`, confirms that the details object is there, and then pulls both values from `message.stop_details`.

```ruby
if message.stop_reason == :refusal && message.stop_details
  details = message.stop_details
  puts "Refused (#{details.category}): #{details.explanation}"
end
```